**Q: I've always relied on Claude Code still asking before it writes to `.git/` or my shell config, even under `--dangerously-skip-permissions`. That's still true, right?**

That stopped being true in spring 2026, in two steps. Claude Code 2.1.121 (April 28, 2026) removed the prompts under that flag for writes to `.claude/skills/`, `.claude/agents/` and `.claude/commands/`. Version 2.1.126 (May 1, 2026) went further: the bypass was extended to writes to `.claude/`, `.git/`, `.vscode/`, shell config files and other paths that had previously been protected.

One exception was kept in 2.1.126: catastrophic removal commands still prompt, as a safety net. After that change, you shouldn't count on a prompt before a write to `.git/` or a shell config file when the flag is on.